"Automatically approve" mode in Claude Cowork, also called auto mode, is governed by a pair of organization settings on Team and Enterprise plans. Both are found in **Organization settings > Capabilities**. The first, **Allow "Automatically approve" mode**, decides whether members can use the mode. The second, **Start new tasks in "Automatically approve" mode**, decides whether new chats and tasks can begin in it.